While rewriting a wedding-planner chatbot from Python into Ruby, a developer hunts for the counterpart of one constructor argument. The Python version set `http_client` when it created the Anthropic client, and nothing similar turns up in Ruby.

No counterpart exists. The Anthropic Ruby SDK does not let you swap the HTTP client when you create the client. What `Anthropic::Client.new` accepts is a `proxy` option.

The next step depends on what the old custom client did. If it routed traffic through a proxy, the `proxy` option is the place for that. If it logged or annotated requests, middleware fits: code that runs before each request is sent and after each response is received. Ruby registers it with `middleware: [first, second]` at client creation, and each middleware forwards the request with `call_next.call(request)`.